**Making connector sign-ins finish in the browser**

Claude Desktop can by default complete a connector sign-in inside the app. To send sign-ins started there to the browser instead, a Team or Enterprise administrator sets the Boolean policy `disableConnectorSignInInApp` to true on Claude Desktop 2.26454.0 or later, typing the key in manually when the policy template lacks it. The change needs the app to be quit and reopened. Misspelling the value has the same effect as true. Sign-ins that a local Code session or Cowork task runs for its own MCP server fall outside this setting.